# The dictation key in the Claude Code CLI

Voice dictation in the Claude Code CLI transcribes speech into the prompt input. It has two modes: hold mode records while a key is held down, and tap mode starts on one keypress and sends on a second. Both modes use a single keybinding. The action is named `voice:pushToTalk`, it belongs to the `Chat` context, and out of the box it is assigned to `Space`. Because the binding is shared, changing it affects hold mode and tap mode together.

The binding is changed in `~/.claude/keybindings.json`. This file moves dictation to `meta+k`:

```json
{
  "bindings": [
    {
      "context": "Chat",
      "bindings": {
        "meta+k": "voice:pushToTalk",
        "space": null
      }
    }
  ]
}
```

Only one key drives `voice:pushToTalk` at a time. A custom key takes the place of the default `Space` binding and does not become a second trigger. The `"space": null` entry therefore only makes the intent visible, and the file behaves the same without it.

Which key works well depends on the mode. Hold mode detects a held key through key-repeat and has a warmup period, so a bare letter such as `v` types itself into the prompt during that warmup and should be avoided. `Space` is suitable for hold mode, and a modifier combination such as `meta+k` begins recording on the first keypress with no warmup. Tap mode has no warmup, so most keys are usable there.

A few keys are ruled out in either mode because they are never delivered to terminal applications. `Caps Lock` is one example: an attempt to bind it produces an error.